"They tell us whenever" and "Data lives forever" describe what a controller faces when a vendor's Data Processing Agreement lacks, respectively, a breach notification timeline and a deletion commitment. Closing the first gap takes research into the regulatory floor that applies, then a demand for the playbook position. Closing the second takes the playbook's deletion position plus certification on request. Claude gets these instructions from the `dpa-review` skill in the privacy-legal plugin, part of Anthropic's claude-for-legal repository.